The status-report skill in Anthropic's Operations plugin advises making decisions easy for the leaders who read a status report. Its tip "Make decisions easy" spells out the method: "For each decision needed, provide context and a recommendation." The skill's Decisions Needed table has Context and Recommended Action columns that hold this information.